Learning a writer's style for later sections is helped when the writer describes the edits they want and leaves the document itself untouched. For that reason Claude is told to deliver a note with its first drafted section, asking for requests such as "Make the third paragraph more concise" or "Remove the X bullet - already covered by Y" in place of direct edits. The note is part of the Drafting step of the doc-coauthoring skill in Anthropic's anthropics/skills GitHub repository.